**`--debug` and `--debug-file` for hook debugging**

`claude --debug-file <path>` starts Claude Code and writes the debug log, which holds hook execution details, to a location you choose. `claude --debug` also produces the log, stored at `~/.claude/debug/<session-id>.txt`. The `--debug` flag does not print to the terminal, so open the file to see what your hooks did.

```bash
claude --debug-file <path>
claude --debug
```